**Q: I've got a long backlog to load into Astravue, and I heard the Claude app has bulk operations so it isn't limited to one task at a time. True?**

True. The Astravue App's listing in the Claude marketplace includes four tools with "bulk" in their names. Three act on tasks: `astravue_bulk_create_tasks`, `astravue_bulk_update_tasks` and `astravue_bulk_delete_tasks`. The fourth, `astravue_bulk_create_tags`, creates tags. For loading a backlog, the relevant one is `astravue_bulk_create_tasks`, which is listed separately from the single-item `astravue_create_task`. The listing says that every request runs with your own Astravue permissions and that write actions are explicit and scoped to the work items you name.